**Chicken-and-egg question: if Claude Platform on AWS wants a workspace header on every call, how can I create or list workspaces through the API?**

The premise is too broad. The `anthropic-workspace-id` header identifies the target workspace for inference and resource requests, but the Admin API workspace endpoints on Claude Platform on AWS don't require it.

Those endpoints find their target in one of two ways. Create and list operate on the organization as a whole, so there is no single workspace to name. Get, update, and archive do concern one workspace, and they take its ID, such as `wrkspc_01AbCdEf23GhIj`, in the URL path. A provisioning script can therefore list and create workspaces without holding any workspace ID beforehand.